`accessed_at` and `created_at` are the two RFC 3339 timestamps on an `anthropic_access` activity, the Access Transparency event delivered through the Compliance API Activity Feed. `accessed_at` states when Anthropic personnel accessed the content, which might be earlier than when the activity becomes visible in the feed. `created_at` states when Anthropic recorded the event. Visibility in the feed usually follows shortly after `created_at`, though it can lag.